**Design note: keeping a research agent's context small across models and clouds**

Our research agent calls the Claude Messages API and runs many tool calls per task, so its history might outgrow the context window. We plan to use threshold compaction, a beta feature in which the API summarizes older context automatically once input reaches a set token threshold.

*Rationale.* Summarizing as the limit approaches lets a task run longer than the raw window would allow. There is a quality reason too: responses degrade as a conversation grows, and a concise summary in place of old content keeps the active context small.

*Deployment.* We can call the Claude API directly or use Amazon Bedrock (bedrock-runtime included), Claude Platform on AWS, Microsoft Foundry, or Claude Models on Google Cloud, whether Anthropic managed or Google managed. Threshold compaction is in beta on all of them, and its header is `compact-2026-01-12`.

*Model options.* The Opus choices are `claude-opus-4-6`, `claude-opus-4-7`, `claude-opus-4-8`, `claude-opus-5`, `claude-opus-5-5` and `claude-opus-5-6`. Sonnet is covered by `claude-sonnet-4-6`, `claude-sonnet-5`, `claude-sonnet-5-5` and `claude-sonnet-5-6`, and Haiku by `claude-haiku-4-5-20251001` and `claude-haiku-5-5`. Also supported are `claude-fable-5`, `claude-fable-5-1`, `claude-fable-5-2`, `claude-mythos-preview`, `claude-mythos-5`, `claude-mythos-5-1` and `claude-mythos-5-2`.

*State handling.* Server-side compaction results travel statelessly: the API returns them in its response and our client passes them back in the following request. Our message store therefore keeps each full response, including the `compaction` block that carries the summary. The feature is eligible for zero data retention (ZDR), subject to restrictions on Covered Models.